The Runpod plugin in the Claude marketplace lets users run Runpod tasks. Its listing names four areas that these tasks cover: pods, serverless, templates and volumes. Two tools are named for carrying out the work, `runpodctl` and `flash`. The plugin is the Anthropic-verified package of official Runpod agent skills and the Runpod MCP server.